A knitting-pattern assistant lets crafters go back and change their yarn weight, and the app overwrites the original message. Its developer is shortlisting models and wonders whether a different company account would tolerate that habit.

On several models no account is spared. The preserved-thinking / history-editing check returns a 400 when a request sends back a thinking block (earlier model reasoning) after the system prompt, tool list or an earlier message changed. It covers every account on:

- Claude Fable 5.2
- Claude Mythos 5.2
- Claude Opus 5.6
- Claude Sonnet 5.6
- Claude Mythos 5.1, when used on the Claude API, Vertex or Foundry

Switching accounts therefore changes nothing for these choices. The developer should make the harness stop editing history, for example by sending the new yarn weight as a fresh message and leaving the old one untouched.